**Q: So my C++/CLI wrapper for the Zoom Video SDK fires a preview event with a Bitmap, but my WPF window wants a BitmapSource. Where do I hook the two together?**

Do it in the C# interop layer, which sits between the wrapper and the window. The Zoom plugin's UI Integration Guide for Zoom Video SDK Windows, in Anthropic's knowledge-work-plugins repository, shows this handler:

```csharp
// Event handler bridges C++/CLI Bitmap to WPF BitmapSource
_sdkManager.PreviewVideoReceived += (sender, e) => {
    var wpfFrame = ConvertBitmapToBitmapSource(e.Frame);
    PreviewVideoReceived?.Invoke(this, new VideoFrameEventArgs(wpfFrame, "self"));
};
```

The interop code subscribes to `PreviewVideoReceived` on `_sdkManager`, the C++/CLI wrapper. It converts `e.Frame` with `ConvertBitmapToBitmapSource`, the guide's helper that turns a `Bitmap` into a frozen `BitmapSource`. It then raises its own event, also named `PreviewVideoReceived`, passing the converted frame and the string `"self"`.